Code that branches on why a response ended needs another case when it goes from Claude Opus 4.1 to Claude Opus 5.6 (`claude-opus-5-6`). The Messages API `stop_reason` value to cover is `model_context_window_exceeded`. Look at your tool definitions during the same pass: if one of them is an earlier version of the text editor tool, update it. These tasks come on top of the other Claude Opus 4.1 changes, such as removing prefill and sampling parameters.